**Keeping chats in an upgraded Claude project**

Chats can vanish from a new project in Claude because of something done to a different project. This happens when you upgrade a project and later delete the one you upgraded from: its chats are permanently deleted, so the new project loses them too. To keep those conversations available, leave the original project in place after the upgrade. Deleted chats can't be recovered, since project deletion in Claude is permanent.